**Say a Zoom Video SDK session ends and I never recorded someone leaving. What happens to their minutes in webhook tracking?**

They are still counted. In the webhook method of the Zoom plugin's minutes-calculation guide (anthropics/knowledge-work-plugins), the handler for `session.ended` gives any participant without a recorded leave time the session's `end_time` as their leave time:

```javascript
const endTime = new Date(object.end_time);
let totalMinutes = 0;

session.participants.forEach((participant, participantId) => {
  if (!participant.leaveTime) {
    participant.leaveTime = endTime;
  }
  const duration = (participant.leaveTime - participant.joinTime) / 1000 / 60;
  totalMinutes += duration;
});
```

After the participant-minutes (each person's time in the session, summed) are totaled, the handler saves a usage record and removes the session from the active sessions.